**Rejecting browser requests from other sites in an MCP App server**

Browser requests coming from anywhere but localhost and claude.ai are turned away by the MCP Apps example server, a TypeScript Model Context Protocol server running on Express. The permitted sites are written as an array of strings and given to one piece of middleware on the Express app. That middleware comes from the `@modelcontextprotocol/express` package and is called `originValidation`.

```typescript
import { originValidation } from "@modelcontextprotocol/express";
import express from "express";

const expressApp = express();
// Reject browser requests from any other site
expressApp.use(originValidation(["localhost", "claude.ai"]));
```